Before investing time in an AI tool, a caterer with a tiny team wants to hear from very small companies about money earned and about how often the results are right.

Two owners spoke to those points during the first leg of Anthropic's Claude SMB Tour. Dan Ninerell, founder of Modern Classical Chefs in South Jersey, New Jersey, said: "I made $20,000 in the last month and a half using Claude to do these professional proposals." Bill Hood, co-founder of TruckingMBA in Chattanooga, Tennessee, a five-person company, said that his team tells Claude what the end goal is, and "It goes and tests, and 90% of the time it gets it right." Both figures are the owners' own estimates of their experience, as quoted by Anthropic in its Claude for Small Business announcement.